The `tags` object on a Claude Compliance API local session holds labels, such as a cost code, that a user set on the session. A local session is a conversation that runs on the user's machine. Users can tag local Claude Code or Cowork sessions that aren't in a claude.ai project, and tags are available to eligible Claude Enterprise organizations. The list, retrieve and messages endpoints for local sessions all return the object, in the same format as a chat's `tags` object.

```json
"tags": {
  "cost_code": "CC-4410"
}
```